**Q: I assume I'd have to write HogQL myself to get analytics out of the PostHog connector for Claude. Right?**

No, that's not required. The Claude marketplace listing for the PostHog connector says you can query analytics using either HogQL or natural language. People comfortable with HogQL can use it, and everyone else can phrase the question in ordinary words. The listing also says that results include inline charts. Those charts let you visualize trends without leaving the conversation, so a question about a trend in your product data can be answered with a chart in the same chat where you asked it.